A new platform engineer, Tomasz, wants to write the smallest Terraform block that will put his team's agent to work, and he needs to know which fields he cannot leave out.

In the Anthropic Terraform provider, the `anthropic_beta_deployment` resource creates a deployment, a configured instance of an agent, and it has four required arguments: `agent`, `environment_id`, `initial_events` and `name`. The `agent` argument takes an `agent` object with the agent's `id` and an optional `version`, and that agent must exist and not be archived. `name` is a human-readable name.

```terraform
resource "anthropic_beta_deployment" "example_beta_deployment" {
  agent          = { agent = { id = "agent_011CZkYpogX7uDKUyvBTophP" } }
  environment_id = "env_011CZkZ9X2dpNyB7HsEFoRfW"
  initial_events = [
    {
      user_message = {
        content = [
          {
            text = { text = "Compile yesterday's orders into report.md." }
          },
        ]
      }
    },
  ]
  name = "Daily order report"
}
```

The IDs, name and prompt are sample values. Other arguments, such as `schedule` and `budget`, are optional.